The "adding to calendar…" spinner in a TypeScript wedding-planner app sometimes never stops. The app streams Claude's responses and hides the spinner when a tool call's block closes.

With strict tool use on the Claude API, where a tool's input must match its schema, a stream can end in `schema_enforcement_failed`. Models later than Claude 5.5 can return that stop reason, and it arrives in the `message_delta` event. The block of the strict call that doesn't match can stay open, so the interface shouldn't depend on it closing.

In Python and TypeScript, a stream helper's final message can also end with a `tool_use` block whose `input` is incomplete. Parse a strict tool's input only when the stop reason is `tool_use`, and otherwise don't run the call. On a message thread, a stream that already sent part of a strict call ends with an `error` event.